To show a founder current rather than recorded status, Claude pulls these fields from the Claude Managed Agents API:

```
session:    status, outcome_evaluations[]
deployment: status, schedule.upcoming_runs_at
latest:     usage
```

The session fields are fetched for every session. This refresh happens only on the condition that a key is present in `my-agent/.env`, which Claude loads with `source`. Responses are parsed in python using `strict=False`; jq is ruled out. The procedure comes from the `wrap-up` skill in the GitHub repository anthropics/launch-your-agent.